**Q: Is it true that a single Booz Allen analyst got through more than a hundred repos in under two weeks with Claude Mythos?**

Yes, by the account of Brad Medairy, President of National Cybersecurity at Booz Allen, which used Claude Mythos Preview. "One analyst reviewed eight production systems across 138 repositories in twelve days," he said in Anthropic's October 6, 2026 article. "Without Mythos, a portfolio review at that scale would have taken us several months with a larger team." Medairy attached a caution: Mythos can create a large set of candidate findings quickly, but teams still need to validate findings, deduplicate systemic patterns and route issues to the right owners.